**Requests succeed on Claude Fable 5.2: what is left to do?**

Clearing the 400 errors doesn't finish a migration from Claude Fable 5. Instructions written for earlier models, including system prompts and skills, should be reread and checked now that Claude Fable 5.2 runs them. Cost and latency need new baselines. The effort level picked for Claude Fable 5 needs testing again as well, using your own evaluations across effort levels, which is the exercise called an effort sweep.